Ana maintains the booking app for a small theatre and asks Claude to update the database schema. She wants to see which schema changes are waiting to be applied before any of them touch the data.

Blast Radius, a Claude Code mod, holds migration commands and reports on them, but how much it can show depends on the tool. For these four commands it lists the pending migrations, using the tool's own status command:

- `manage.py migrate`
- `db:migrate`
- `alembic upgrade`
- `prisma migrate`

The project's own tool is required for this, for example `python3 manage.py showmigrations`. Any other `migrate` command is still held, but the pane shows only a note that the mod can't list the pending migrations for that tool. In either case Ana decides with Proceed or Cancel.